Adjusting the prompt caching breakpoint, the `cache_control` marker in a Claude API request, on every turn keeps almost all of a growing conversation in the cache. In the Claude Cookbook's multi-turn example from August 14, 2024, which used `claude-sonnet-4-5` and a system prompt containing Pride and Prejudice, nearly 100% of input tokens were cached after the first turn. Turns 2, 3 and 4 each reported 100.0%, and as a result the next user message was read nearly instantly.